A solar installer's agent gathers panel datasheets from three manufacturers' sites. Its developer wrote a function that approves only those domains and assumed that every page load would pass through it. Then a footer link took Claude to a fourth site, and the function was never called.

In the browser toolset, in beta in the Python and TypeScript SDKs, that function is the URL policy. The developer writes it and passes it at construction:

```python
browser = MyBrowser(backend, url_policy=url_policy)
```

TypeScript names the option `urlPolicy`, and `MyBrowser` is the developer's driver class. The SDK calls the policy before each `navigate` to a URL and at no other time. Requests that a page makes itself, links that Claude clicks and redirects all go unseen by it. To cover those routes, the driver has to intercept requests.